`x-api-key` is accepted by Claude in Microsoft Foundry as a header for API key authentication, and so is `api-key`; a request can use either one. The value to send is the **Key** shown on your Claude deployment's **Details** tab in the Foundry portal. Treat it as a secret. Anyone who obtains it can make requests to Claude through your Foundry resource, so keep it out of version control and never share it publicly.